Self-employment tax, the tax bracket and the Social Security wage base are all defined against a whole year of income, so a partial-year profit is the wrong input for them. The calculation therefore starts from annualized net profit, the year-to-date figure projected over twelve months. Both self-employment tax and federal income tax are worked out on it, and the annual total is afterwards split across quarters. Anthropic's Small Business plugin prescribes this sequence in its tax-season-organizer skill.